**We process protected health information, but we've signed a BAA with Anthropic. My understanding is that the BAA clears us for Enterprise Frontier Safeguards. Correct?**

That understanding is mistaken. On Claude Platform, accepting the terms grants access to Enterprise Frontier Safeguards (EFS, in beta) only to organizations that don't process protected health information (PHI). Having a Business Associate Agreement (BAA) with Anthropic leaves that rule unchanged, so an organization processing PHI doesn't gain EFS access by accepting the terms.

A related limit concerns the HIPAA readiness setting: any organization that has HIPAA readiness turned on can't get EFS. Check both points, PHI processing and HIPAA readiness, before you apply.